**Dropping preview methods and explaining stalled sessions**

Nadia's team has a rule against shipping admin tooling on preview interfaces, so her dashboard for usage numbers, spending caps and role assignments has been on hold. Her agent monitoring also lumps every failed session under "unknown error".

Version 1.4.0 of the Anthropic TypeScript SDK, released on 2026-11-02, addressed both. It added GA (generally available) methods for analytics, spend limits and RBAC, meaning role-based access control, so the dashboard can be written against those methods.

The release also added two session error types, `tool_use_limit_reached_error` and `compaction_limit_reached_error`. Nadia upgrades to 1.4.0 and adds a case for each to her monitoring code, so a session that reached a tool use limit is reported separately from one that reached a compaction limit.